Support staff at a grant-writing assistant are drafting two email templates for customers who must redo something in the browser, and they aren't sure whether "re-approve" and "reconnect" are the same request.

The product bills through Linked billing, a beta feature of the Claude API where customers pay for Claude usage from their own Claude organization. Two distinct terms apply when an app with existing customers changes:

* **Approve again:** The product sends the customer through the same approval as on first linking. It uses the customer's existing user profile and does not unlink them beforehand.
* **Link again:** The product follows the separate procedure named "Link a customer again", which covers each case.

Getting a refresh token for a linked customer calls for approving again. After a change of operator service account (the account that bills customers), customers whose tokens the product uses must link again.